Which comes first when copying a conversation turn by turn: Claude's reply, the stop check, or the tool results? A developer of a bike-route planner on Claude Opus 5.6 needs the answer to keep a restartable history beside the Claude API's Python tool runner, `client.beta.messages.tool_runner(..., stream=True)`.

The order is fixed for each yielded stream: take the final message, append it as the assistant turn, check `stop_reason`, and only then add the tool results for a turn that continues.

```python
for stream in runner:
    for event in stream:
        ...
    message = stream.get_final_message()
    history.append({"role": "assistant", "content": message.content})
    if message.stop_reason not in ("tool_use", "pause_turn"):
        break
    tool_response = runner.generate_tool_call_response()
    if tool_response is not None:
        history.append(tool_response)
```

The check precedes `generate_tool_call_response()` because that call executes the tools. The `None` test covers paused turns, which have no tool results.